**The browser login for our managed MCP server finishes fine, and I already entered a Client ID, so why does Claude Desktop fail right afterward?**

A **Client ID** alone isn't enough for every identity provider. Open `main.log` on the user's device and look for an error from the token endpoint, for example `client_secret is missing`. That pattern, a successful browser step followed by a failed connection, means the provider also requires the OAuth client's secret. Add two things to the server's entry: the **Authorization server**, and the secret itself. With **OAuth** set to **Bring your own client**, the secret goes in either **Client secret** or **Client secret helper script**.